No redesign of the agent's logic is needed to take this kind of Claude multiagent loop to real workloads. Effort belongs in the layer that executes things, such as isolated interpreters, a sturdier journal store and a session-wide subagent cap. The way the model is told about the mode, the consent granted in the tool description, the practice of journaling and the check by verifier subagents all carry over as they are. These four are the patterns of the Python orchestration mode example for the Claude API.